A budget analyst combines token figures from several Anthropic products in a hand-maintained spreadsheet each month and now has to add the Office add-in.

If her organization sends Office agents telemetry to a custom OpenTelemetry collector (Claude Enterprise, or Amazon Bedrock, Google Vertex AI and gateway deployments), the `office_agent.token.usage` span event provides the numbers. It is emitted on each `agent.stream` span, one API call to Claude, once per non-zero token type, with:

- `token_usage.type`: `input`, `output`, `cacheRead` or `cacheCreation`
- `token_usage.model`
- `token_usage.token_count`

A token type with a count of zero produces no event. The event mirrors the `*.token.usage` counter shape emitted by other Anthropic products, so a single collector can aggregate token cost across products by grouping on `service.name`. For Office agents, that attribute has the fixed value `office-agent`.